**A briefing that is ready with the laptop closed**

A closed laptop does not stop a scheduled briefing in Claude's Cowork workspace from being prepared, and the result can be picked up on desktop, web or mobile. The reason is that such briefings run by default on Anthropic's servers. This way of running is called remote sessions, and its availability depends on your Claude plan.